**Starting a clean store without losing earlier knowledge**

Moving an agent to an empty memory store would cut it off from what it saved earlier, while staying on an overgrown store keeps adding to the clutter. Claude Managed Agents does not force that choice, because one session can use an old and a new memory store (beta) at the same time. New content is written to the freshly attached store, and earlier content is still read from the original. The arrangement depends on attaching the original store with `read_only` access.